`MessageCreateParams.builder()` constructs the request for a streaming call in the Claude Java SDK. The documented streaming example sets the model to `claude-opus-5-6`, sets `maxTokens` to `64000L`, adds the user message "Write a haiku", and finishes with `build()`. The resulting object is the argument to `client.messages().createStreaming(params)`.

```java
MessageCreateParams params = MessageCreateParams.builder()
    .model("claude-opus-5-6")
    .maxTokens(64000L)
    .addUserMessage("Write a haiku")
    .build();
```